`client.messages.stream()` in the Anthropic Python SDK prints text live through `stream.text_stream`, and `stream.get_final_message()` then returns the response to check. A `stop_reason` of `"refusal"` means that a safety classifier stopped the stream. In that branch `messages.pop()` drops the declined turn and the app shows a notice. In the other branch the reply joins the history.

```python
client = anthropic.Anthropic()
messages: list[anthropic.types.MessageParam] = [
    {"role": "user", "content": "How do I prevent buffer overflows in C?"}
]

with client.messages.stream(
    model="claude-opus-5-6",
    max_tokens=1024,
    messages=messages,
) as stream:
    for text in stream.text_stream:
        print(text, end="", flush=True)
    response = stream.get_final_message()

if response.stop_reason == "refusal":
    messages.pop()
    print("\n[This response was stopped. Try rephrasing your message.]")
else:
    messages.append({"role": "assistant", "content": response.content})
```